The organization-level memory switch on Claude Team and Enterprise plans doesn't delete anything when an owner turns it off. Existing memory entries remain, they still appear in data exports, and Claude can use them again if an owner turns memory back on. While memory is off, users can't view or delete their entries in Settings. A custom data retention period that covers chats, if the organization has one, still applies during that time.